An event-planning service has Claude generate attendance charts for organizers. The developer read that sandbox data lasts no more than 30 days, so she skipped writing any cleanup and assumed that old charts would vanish. Months later, the charts can still be downloaded.

Two lifetimes are at work in the Claude API's code execution tool, which runs commands and creates files in a sandboxed container. Data inside the container is retained for up to 30 days. Files that the tool creates in the Files API, the platform's API for uploading and downloading files, follow a different rule: they remain until the developer deletes them.

Her charts are Files API files, which is why `GET /v1/files/{file_id}/content` still returns them. Organizers can therefore fetch older charts, and if she wants them gone, her service has to delete them itself.